**Full per-case trajectories**

A full trajectory is the complete record of one (case, rep) pair in an eval, where a rep is one repeated trial of a test case. For an eval of a Claude API application, it holds every message, every tool call and its result, and every error, plus the grader's own inputs and outputs. With trajectories saved, a surprising score can be traced to a fact about the model or a bug in the eval without re-running. Saving them is the highest-leverage habit for a debuggable eval.